qpdf is a command-line tool that can merge PDF files. In Anthropic's pdf skill, found at `skills/pdf/SKILL.md` in the anthropics/skills GitHub repository, the Quick Reference table names qpdf as the best tool for the task "Command line merge". The skill's merge example lists the input files after `--empty --pages` and gives the output file after `--`:

```bash
qpdf --empty --pages file1.pdf file2.pdf -- merged.pdf
```